Automation that manages API keys, workspaces, invites, and organization members needs the Claude Platform Admin API. One Workload Identity Federation scope opens that API in full, with a few requests excepted. Tokens holding it may create or change federation rules only where the scope is `workspace:inference` or `workspace:developer`, and an issuer behind a differently scoped rule is beyond their ability to update. This scope is `org:admin`.